**Forcing a work item to halt in a Claude API environment**

When a work item must stop immediately and skip graceful shutdown, the request sets the boolean `force` to true. The field is optional and defaults to false, so the immediate stop happens only when it is asked for. `force` is defined on the `BetaSelfHostedWorkStopRequest` object, the request to stop a work item. The operation is `POST /v1/environments/{environment_id}/work/{work_id}/stop`, listed as Stop Work among the Work endpoints of the Claude API's beta Environments reference.